Three beta models for Claude's computer use tool appear on Amazon Bedrock (bedrock-runtime) and are absent from both Amazon Bedrock and Microsoft Foundry (hosted on Azure): Claude Sonnet 4.6, Opus 4.6 and Opus 4.5, the last deprecated on Anthropic-operated platforms. They also run desktop control on Claude Platform on AWS, the Claude API, Microsoft Foundry (hosted on Anthropic) and both Claude Models on Google Cloud offerings. All need the `computer-use-2025-11-24` beta header. With Amazon Bedrock's InvokeModel API, the value goes in the request body in place of a header:

```json
{"anthropic_beta": ["computer-use-2025-11-24"]}
```